Claude Slides is the feature that creates a slide deck when you ask for one in a conversation with Claude. You can make the request in any conversation, whether you're using Claude on the web, in the desktop app, in the mobile app, or in Claude Code. The deck opens beside the conversation, and from there you can edit it, present it and download it.